The closure given to `middleware::from_fn()` in the Anthropic Rust SDK (beta) is async and takes two arguments, `request` and `next`. A logging middleware uses them like this:

```rust
let log = middleware::from_fn(async |request, next| {
    let response = next.run(request).await?;
    println!("{}", response.status());
    Ok(response)
});
```

`next.run(request)` passes the request on and yields the response. The closure prints the status and then hands the response back with `Ok(response)`. Register the middleware with `ClientBuilder::from_env().middleware(log).build()?`.